# Upgrade notes: three searches to run before adopting TypeScript SDK 0.122.0

TypeScript SDK 0.122.0 changed the beta Files and Skills clients on August 27, 2026. The same changes shipped in Python SDK 1.2.0, Go SDK 1.68.0, Java SDK 2.59.0, Ruby SDK 1.67.0, and C# SDK 12.44.0. Three text searches of a codebase locate the affected lines.

**Search for `BetaSkill`.** This beta Messages type is the container Skill reference. It was renamed `BetaContainerSkill`, so imports and annotations take the new name.

**Search for `client.beta.skills`.** The client no longer sends the `skills-2025-10-02` beta header, and its responses now have the same shapes as those from `client.skills`. Deletion deserves the closest reading: `client.beta.skills.delete()` now removes a Skill together with all of its versions. Any cleanup job that calls it should be checked to confirm that losing every version is intended.

**Search for `client.beta.files`.** This client stopped sending `files-api-2025-04-14` and returns the shapes that `client.files` returns. Parsing code written against the beta shapes needs review.

A fourth search is worthwhile for the header strings themselves:

```
files-api-2025-04-14
skills-2025-10-02
```

The header decides which shape comes back. A request that still sends one of these beta headers keeps receiving the beta shapes. If a shared HTTP wrapper adds `files-api-2025-04-14` on its own, file responses stay in the beta form after the upgrade, even though the SDK itself no longer sends the header. A team can remove the header and update its parsing in the same change.